Imagine a dashboard that counts failed jobs built on Claude Managed Agents. It needs to fetch each ended session before labeling it, because the final status is shared by two outcomes. A session that ran to completion and a session stopped by an unrecoverable error both land in the same irreversible, unusable state. That state is reported as `terminated`, a value that says the session is over without saying whether it failed.